An engineer on a crossword-clue generator for puzzle publishers is designing a reconciliation job. It would scan the company's Claude charges for requests that a publisher was supposed to pay for but that fell back to the company when the publisher's funds ran out.

With Linked billing, in beta on the Claude API, no such fallback exists. If Anthropic can't bill the customer for a customer-paid request, the API refuses the request and never charges the developer in its place. The usual causes are a reached spend cap for the app or monthly spend limit for the organization, no credit on the customer's account that can pay, and an ended connection.

The effort belongs in refusal handling. To serve a refused request anyway, the back end resends it as developer-paid:

```json
"billing_policy": { "bill_to": "self" }
```

That resend is unavailable if Anthropic has limited the developer's organization to billing customers.